A server restart follows two kinds of change on self-hosted Claude Managed Agents: editing the email settings, and adding your own certificate authority as trusted. The restart has a side effect on risk detection, the feature that checks daily for high-risk sessions and emails you about them. If one of its checks is running at that moment, the restart fails that check.